**When a Windows policy blocks a Claude Code background session**

A software restriction policy on Windows, for example Group Policy or AppLocker, can block the program Claude Code launches after `/background` or `claude --bg`. Windows then refuses the start with an error code that lacks a standard name, and Claude Code surfaces it as `EUNKNOWN`. The full text is `Couldn't reach the background service (spawn background service: EUNKNOWN: unknown error, uv_spawn) — run 'claude daemon status'`, and on some accounts the word `daemon` replaces `background service`. Such a policy is the usual cause of this error.